A process cannot be automated without a reliable way to monitor and verify what it produces, argues Anthropic's August 2026 "Claude Code guide for startups." No company it features lets agents merge to the main branch and hopes things work out, and many work in highly regulated industries where strong governance frameworks are required. The principle follows necessarily from the guide's second rule, "Automate the tedium," and it stands as rule three under the title "Trust, but verify."